**Question:** Our Claude plugin is really just for our own engineers, and it would be useless to anyone else. Is putting it in the public directory the only way to get it to them?

**Answer:** A public listing isn't required. Anthropic's directory at claude.ai/directory is the catalog of plugins and connectors that people browse inside Claude, and you can share a plugin without it in two ways. One is to use your own marketplace for Claude Code. The other is to roll the plugin out to your whole organization. If you later want a public listing, you would submit the plugin to the directory from a paid Claude plan, and Anthropic would check it before listing it.